A business development lead asks for a trial forecast and writes her own definition of success into the request. She wants to know whether that definition is passed to the agents that check the report against public material.

The Clinical Trial Forecast skill, in Anthropic's anthropics/life-sciences repository, addresses this in its claim-extraction prompt. Anything that comes only from the person's request in `question.md`, or from the background supplied in `intake/`, is treated as confidential. The prompt's examples are a bar, a threshold, a definition of success, or any other figure the request set. Such material is kept out of `public_claim` and `public_context`, the standalone restatements written for the checkers, who never see the report. If her definition appears only in her request, the prompt tells Claude to leave it out of those fields.